**Configuring Box for Claude Desktop without the Enterprise Admin Console**

Organizations that deliver Claude Desktop configuration on third-party inference through MDM or a bootstrap server, rather than the Enterprise Admin Console, define Box's remote MCP server as JSON. Console entries rely on a helper script on each device for the secret, while this form can include the secret in the entry itself:

```json
{
  "name": "Box",
  "transport": "http",
  "url": "https://mcp.box.com",
  "oauth": {
    "clientId": "YOUR_BOX_CLIENT_ID",
    "clientSecret": "YOUR_BOX_CLIENT_SECRET",
    "authorizationServer": ["https://api.box.com"]
  }
}
```

The field holding the inline secret is `clientSecret`, nested under `oauth`.